**Where did the accuracy gain come from, the model or the cleanup?**

Mostly the cleanup, in one measured Claude migration. With a long and badly outdated prompt, switching to the newer model left accuracy almost where it was, and removing the dated content recovered over ten times the gap. With only a little planted cruft, the same migration showed roughly 2×. The staler the prompt, the larger the multiple. The cleanup step is the prompt audit, which is placed ahead of model and effort comparisons in a cost-reduction search.